Agent Proxy is the Claude Tag component that injects a connector's credential at the network boundary, outside the sandbox. For the Amplitude connector's API key route, once an admin has restricted the credential to `GET`, Agent Proxy attaches the API key and secret key only to `GET` requests under `/api/`. A request outside that restriction, such as a write or a user-deletion call, doesn't match the credential, never receives the key pair, and can't authenticate to Amplitude.